**Questions and answers on the limits of `custom-connector`**

*Does the skill deploy and run a connector for the plant?*
No. The `custom-connector` skill, part of the Claude for Manufacturing plugin, says that a Claude skill produces artifacts and does not stand up or host infrastructure. That boundary applies at every rung of its access ladder, the ordered series of methods it tries for reaching a manufacturing system. It warns that scoping it as a deployment tool is the most common way to get it wrong.

*When does building begin?*
Late in the process. The skill's quick start has Claude identify the system precisely, scope the need, and work the ladder in order. Claude then reports the finding and its tier before building anything, picks the tier, records the reason along with what was ruled out, and handles credentials narrowly. Only after that does it build what was scoped and map the result onto the consolidated schema. Testing against real data comes next, and the last item is saying how the connection will break.

*Do the plugin's other skills need edits once a new system is connected?*
They do not. Whatever the skill reaches is mapped onto the consolidated dataset schema provided by the `data-consolidate` skill, with `shared/contracts/consolidated-dataset.md` as the mapping target, so downstream skills stay as they are.

*What is the customer told about the trade-offs?*
For each rung, Claude is instructed to give a plain statement of three things: what the customer gets, what it costs, and how it will eventually break. The quick start adds a note on timing for the third, which is to be said "while the customer is still listening".